An ERP administrator sees the same work order number on two rows and is about to delete one. Before doing so, she wants to know what else could have produced the repeat.

The data-consolidate skill in Claude for Manufacturing calls this a duplicate key (Class 8), a key appearing more than once where it should be unique, and lists three possible meanings:

- It is a genuine duplicate that needs deleting.
- It is a corrected record that was appended rather than replaced.
- Two systems are using the same number space for different things.

Only the first is described as needing deletion. The skill applies no automatic fix to this class. It tells Claude to show both rows with their full values so that the user can say which is real.